**I have treated and untreated samples and want to know what changed between them. I assumed Claude Science could only do this from raw counts, and only for genes. Is that right?**

Both assumptions are too narrow. To compare gene expression between groups in Claude Science, you can attach either your counts or your test results, then ask Claude which genes or pathways differ between the groups. Proteins can be compared the same way.

After Claude answers, select the result on a computer to explore it in the gene expression viewer beside your chat. Counts do matter in one place: the **Heatmap** view, which shows the top genes' levels in each sample, needs them. You must have added Claude Science to Claude before the viewer is available.